"Using Claude for Legal Work: Privilege, Confidentiality, and How to Think About Configuration" is an article in the Claude Help Center at support.claude.com. It belongs to the "Privacy and legal" collection. The article deals with the use of Claude for legal work and covers three subjects: privilege, confidentiality, and how to think about configuration.